**Q: Setup for our Claude Enterprise MCP tunnel just logged `init completed successfully`. I assume I should keep the setup token around so certificate renewals keep working?**

No, have it revoked now. With the **Setup token** certificate option, the token lets the tunnel stack's setup component add its certificate authority (CA) to the tunnel. Once setup passes, neither the running install nor its certificate renewals need the token.

Leaving it active carries a real risk. Until the setup token is revoked or expires, whoever holds it can add a CA to the tunnel or revoke one. Ask an Owner of your claude.ai organization to revoke it as soon as setup succeeds. If no setup token was ever created for the tunnel, there is nothing to revoke.